**Q: Did Bun's Rust rewrite actually ship? Any catch?**

Yes. As of Anthropic's July 16, 2026 article on code migrations, the migration of Bun from Zig to Rust was in production. Jarred Sumner, Bun's co-founder and a Member of Technical Staff at Anthropic, carried it out with Claude Code. Anthropic notes that every migration has tradeoffs and gives one for this port: about 4% of the Rust code sat inside "unsafe" blocks. Most of those were single-line pointer operations at C/C++ boundaries.